A developer's Claude Code mod crashes with `ui.open: focus is true or left out` whenever her to-do list is empty. She had written `focus: items.length > 0`, expecting a boolean to work either way.

In `$.ui.open`, the call that opens a mod's pane, three optional fields accept nothing but `true`: `focus`, `closeOnEscape` and `holdToasts`. Passing `false` to any of them throws an error like the one she saw. Turning an option off means leaving the key out entirely.

For a conditional setting, she builds the base object first and adds the field only when the condition holds:

```javascript
const pane = { id: 'hello-tabs', title: 'Hello tabs' }
await $.ui.open(items.length > 0 ? { ...pane, focus: true } : pane)
```

Now the pane requests keyboard focus only when `items` has entries.